An ecologist already knows what she will study: pollinator decline along a river valley. Her only open question is how to judge whether the project has succeeded, and she has no wish to sit through brainstorming for a topic she settled months ago.

She can still use the Scientific Problem Selection skill for Claude, because it does not demand the full sequence. The skill works either as an end-to-end collaborator across the whole process or for any single step of it. Selecting appropriate success metrics is one part of its workflow, so she can work with Claude on that alone. Her new graduate student, who has no topic yet, could use the same skill end to end, from initial ideation through project execution, including idea generation, risk assessment through assumption analysis, fixing parameters and navigating decision trees.